A record label failed to match when a music-licensing platform compared its clients with Anthropic's file of qualifying companies, and the developer stored the outcome in a column named `final_result`.

The outcome isn't final. Anthropic's eligibility list for zero data retention (ZDR) on Claude Platform changes over time, and Anthropic publishes it as a series of versions. Every version is one complete CSV file, with its own ID that begins with `elst_`.

Two habits follow for the licensing platform. It downloads the list once for each version and compares all of its end customers (its client companies) with that one copy, instead of fetching it again for each client. And when a new version is published, it checks the end customers who didn't match again, the record label included, recording the version's ID, the date and the result.